**Fetching a login code from email**

Marcus manages rental properties and keeps switching to his inbox to copy single-use codes while Claude looks up listings on a property site. He would like to skip the copying.

When Claude works in Claude Desktop's built-in browser, it can locate a one-time sign-in code in his connected apps, such as email, and offer it for approval. Marcus chooses **Fill in** to use the found code or **Type it instead** to enter it himself, after checking the named site and confirming that he asked for the code.

The two routes differ. The secure form is designed to keep a typed code out of the chat, whereas Claude sees any code it finds, and that code remains in the chat. Some organizations don't offer sign-in codes, and on Team and Enterprise plans an owner decides whether Claude may find them.